An e-commerce company's live chat handles declined Claude API requests smoothly by moving them to a second model. Its overnight job that writes product descriptions does not: refusals show up there, with `stop_reason` set to `refusal`, and no second model is ever tried.

A likely reason is that those requests skipped fallback, the mechanism that retries a refused request on another model. Code paths such as a retry handler, a background worker, or a subagent can send a request without fallback even when the main path has it. The overnight job is a background worker of exactly this kind.

If the company uses client-side fallback, there is a further condition. The client-side middleware handles only calls to the beta Messages methods, so a worker calling other methods is not covered. The developer audits each place that sends requests and confirms that fallback applies there.